Nonprofits and academic institutions are the two kinds of organization that Anthropic names as able to get a Claude plan intended for research labs. Anthropic's life sciences page, where the company lists its plans for scientific teams, describes the offering as "now available" to both groups. The plan is called the Team plan for research labs.